A wedding photographer's shoot planner, built on the Claude API with `claude-opus-5-6`, gets a `get_weather` request that has a unit but no place. The current handler throws away the whole chat and makes the photographer type everything again.

The conversation can continue instead. The app answers Claude's `tool_use` block (its request to run the tool) with a `tool_result` block that names exactly what is absent and flags the call as an error:

```json
{
  "role": "user",
  "content": [
    {
      "type": "tool_result",
      "tool_use_id": "toolu_01A09q90qw90lq917835lq9",
      "content": "Error: Missing required 'location' parameter",
      "is_error": true
    }
  ]
}
```

Claude can then call the tool again with the missing information filled in. The request keeps the earlier messages and the same `tools`. The loop should limit retries, and during development, richer tool `description` values are the best remedy for such calls.